Ravi is running a one-hour workshop and wants attendees to see Claude Code's spinner tips, which he normally keeps off. His plan was to edit his settings file beforehand and remember to change it back.

The `--settings` flag does this without an edit. It accepts a file or inline JSON:

```bash
claude --settings '{"spinnerTipsEnabled": true}'
```

Command line settings sit above project local, shared project, and user settings, so this session shows tips even though his files say `false`. Managed settings are the exception: `--settings` does not override a key that an organization manages.

The flag lasts one session and writes to no file, so Ravi's usual values apply again the next time he starts Claude Code without it. In `/status`, these settings appear as `Command line arguments`.